Facing two empty boxes in the Claude Console, a developer making a board-repair tracker for an electronics shop nearly types his container's name, `hello-mcp`, into the first one. He is attaching a private server to a test agent and has to say where it lives.

With MCP tunnels on Claude Platform (research preview; request access first), the **Subdomain** box takes a route name from the tunnel proxy's config. A route maps a name to the internal address of an MCP server. The quickstart defines one in `config/mcp-proxy.yaml`:

```yaml
routes:
  echo: http://hello-mcp:9000
```

The name on the left is the one to enter. Under **MCP servers**, he clicks **MCP server**, selects the tunnel, and sets **Subdomain** to `echo` and **Path** to `mcp`. Together they match the address where Claude reaches the sample server: `https://echo.<your-tunnel-domain>/mcp`.